**`resumption_token_required` (HTTP 400)**

`resumption_token_required` is a 400 error code of the beta Claude Messages API, reported in `error.details.error_code`. It means that with `resumption` enabled, only a token can continue the response. Send the token from the paused response. If that response has no token, there are two alternatives: start a new turn, or disable `resumption`.